The smallest valid request for registering an OIDC issuer in the Claude API supplies just two strings: the value to match against a token's `iss` claim, at least one character long, and a name for the issuer. These go in `issuer_url` and `name`. A caller may leave out `jwks`, `check_jti` and `max_jwt_lifetime_seconds` from the body, along with the `anthropic-beta` and `anthropic-version` headers. The endpoint with this shape is Create Federation Issuer (beta), at `POST /v1/organizations/federation_issuers`.

```json
{ "name": "github-actions", "issuer_url": "https://token.actions.githubusercontent.com" }
```